**Which import paths does beta tool runner code need?**

Defining a tool and running it through the Anthropic Go SDK's beta tool runner touches two packages, one for the API types and one for building runner tools. Both paths include the `/v2` segment. The API types come from `github.com/anthropics/anthropic-sdk-go/v2`, referred to in code as `anthropic`, and the tool constructor comes from `github.com/anthropics/anthropic-sdk-go/v2/toolrunner`. A typical import block for a Claude tool program adds standard library packages alongside them:

```go
import (
    "context"
    "fmt"
    "log"

    "github.com/anthropics/anthropic-sdk-go/v2"
    "github.com/anthropics/anthropic-sdk-go/v2/toolrunner"
)
```